**"Configurable flags" mode**

"Configurable flags" is one of three supervision modes that a professor can choose in Anthropic's Claude for Law School Clinics plugin. In this mode, outputs on flagged topics are labeled `CHECK WITH [PROFESSOR] BEFORE SENDING` or `BEFORE FILING`. Review is informal and there is no queue mechanism. The plugin's supervisor-review-queue skill belongs to a different option: it is active only if the professor chose the formal review workflow.